Building sales battlecards and finding positioning gaps both depend on knowing how competitors position themselves and what their messaging says. For such uses, Claude's Marketing plugin can research the competitors and produce a positioning and messaging comparison that lays out content gaps, opportunities and threats. This output is generated with the `/competitive-brief` command.